`deploymentMode`, the key that restricts Claude Desktop 4.16336.0 or later to third-party inference (`3p`) or to standard claude.ai sign-in (`1p`), belongs in the managed source, such as an MDM profile or registry policy. The app ignores the key when it arrives in a bootstrap server's response. Spelling matters too: Claude Desktop treats a misspelled value as `3p`.